**The `Workflow` tool and dynamic workflows**

The `Workflow` tool runs dynamic workflows in the Claude Agent SDK. It takes the orchestration of many agents and moves it into a script, which the runtime executes outside the conversation context. It is meant for runs that coordinate dozens to hundreds of agents. Ordinary subagents, the separate agent instances that the main agent spawns turn by turn, remain a good fit when only a few tasks are delegated per turn. The tool ships in the TypeScript Agent SDK v0.3.149 and later.